A logistics company once told Anthropic that its organization handles no patient data. Now it is building a tracker for home oxygen deliveries that includes patients' prescriptions. The developer figures that a custom contract through sales will unlock the same organization.

It won't. When a company confirms that an organization doesn't process protected health information (PHI) in order to get Enterprise Frontier Safeguards (EFS), Anthropic adds a record of that confirmation. With the record in place, the organization can't turn on HIPAA readiness for the Claude API by either path: self-serve in the Claude Console with the standard Business Associate Agreement (BAA), or a negotiated BAA. The Console also hides the **HIPAA compliance** card for that organization.

The oxygen tracker needs a separate organization for its PHI workload, with HIPAA readiness set up there. No PHI may be sent to a workspace that uses EFS.